**Q: Which parts of my tool-call handling need attention when an older Claude Opus app moves to Claude Fable 5.2? We stream tool input and parse it with a homemade parser.**

Coming from Claude Opus 4.5 or earlier, make two changes. Remove the `fine-grained-tool-streaming-2025-05-14` beta header, then turn on fine-grained streaming individually for each user-defined tool that needs it. Replace the homemade parser with a standard JSON parser for tool input. Coming from Claude Opus 4.1 or earlier, there is a third change: code that matches a tool call's string parameters exactly must allow for trailing newlines on Claude Fable 5.2, for example when comparing a parameter against a list of allowed command names.